**How does anyone check that an MCP SDK really follows the protocol? Do only the top-tier ones get tested?**

All SDKs must undergo conformance testing, according to SEP-1730, the Model Context Protocol (MCP) proposal created on 2025-10-29. The method is protocol trace validation. A test suite executes a scenario against the SDK and collects the protocol messages it sends back. The suite submits that trace to a validator, receives a compliance report, and returns a pass or fail result.

Conformance testing is not the focus of SEP-1730, which leaves the details to a separate Conformance Testing RFC that was listed as forthcoming. For the initial version of tiering, the proposal chose a simplified approach: each SDK has an example server, and simplified conformance tests run against it.